**`pack.py`, the rebuild step that has to wait**

`pack.py` rebuilds a .docx file from an unpacked directory in the example document editing Agent Skill for Claude Platform. Its command takes the directory and the output file name:

```bash
python ooxml/scripts/pack.py unpacked_dir/ output.docx
```

The Skill does not let Claude reach this command right after editing the XML. A bolded line, "Only proceed when validation passes," comes first, so the validation script must succeed before any rebuild. Once `pack.py` has run, one step remains: testing the output document.